`slack_channel_id` applies only to Claude Enterprise organizations and `api_key_id` only to Claude Console organizations, whereas `model` and `actor` apply to all organizations. These are dimensions of Claude's Usage and Cost Analytics API, which is in beta. Using a dimension that doesn't apply normally causes no failure: it is `null` on every row, and its filter matches nothing. The exceptions respond with an error instead. They are `rbac_group_id`, `organization_id`, `claude_project_id`, project tags, and chat and session tags.